After thirty years as a librarian, Harold keeps hearing patrons use the word "AI" for very different things. He also wonders why an assistant seems to have a manner of its own. He wants an entry point that deals with such basics before any deeper topic.

The opening section of the Claude Academy course "AI Capabilities and Limitations" is the place for him to begin. The section is called "Getting started" and holds three lessons:

1. "Intro to AI Capabilities and Limitations"
2. "What We Mean by AI"
3. "How AI Gets Its Character"

The titles of the second and third lessons match his two questions. Once Harold has taken all three at academy.claude.com, the next section in the course is Next Token Prediction, the first of four core topics.